`[mcp-ext-apps-host]` is the prefix of a developer console line in which Claude reports what it did with the origins that an MCP App declared for embedded websites. The relevant line begins with that prefix and names `frameDomains`, the field where the app declares the origins of sites that its view loads in an `<iframe>`. The line isn't always there. When the console has no such line, a developer shouldn't conclude that Claude allowed the origin.